**Every time I reword my agent's prompt, I rerun a little script to see what happens. Can the Claude Console shorten that loop for Managed Agents?**

Yes, through its inline session runner. After configuring a Claude Managed Agents agent in the Console's visual builder, you start a test session directly, send messages to the agent, and watch the event stream, all without leaving the page. No script is needed for that check. The runner is the fastest way to confirm that your system prompt and tool selection produce the behavior you expect. Once the agent works as intended, copy its agent ID and the environment ID into your code to create sessions there. The Console agent builder is in beta on every model.